The monthly bill for a book-club discussion generator is dominated by output tokens. Its prompt has `claude-opus-5-6` reproduce a full paragraph from the novel beside each discussion question, so most of what the model writes is copied text.

Switching to the citations feature of the Claude API might lower that cost. The developer sends the chapter as a `document` block with `citations.enabled=true` and removes the instruction to write out direct quotes. The API then returns the quoted passage in each citation's `cited_text` field, and `cited_text` does not count toward output tokens. It is also not counted toward input tokens when passed back in later conversation turns.

The saving is possible rather than promised. Enabling citations slightly increases input tokens, because of system prompt additions and document chunking, so the developer should compare total usage before and after the change.